**I read that Zoom had already shipped Claude-based features for multilingual meetings. Is that what Anthropic's case study on Zoom says?**

No, the case study describes this as a plan. Zoom planned to expand Zoom AI Companion, its AI assistant, with a focus on cross-cultural communication. Xuedong Huang, Zoom's Chief Technology Officer, said: "We're exploring ways to use Claude to break down language barriers in global meetings and automatically generate culturally nuanced communications." He stated the aim this way: "Our goal is to make Zoom an AI-first productivity hub that adapts to each user's unique needs." At the time of the case study, the language work was at the exploration stage.